**Troubleshooting: async-tool names copied between the Go, Rust and C# SDKs**

*Situation.* An agent that uses async tools on the Claude Messages API is ported between languages, and an identifier is carried over from the wrong SDK. Async tools answer a slow call at once with a running `tool_result`, and they rely on a declared wait tool that Claude calls when it has only a pending result to wait for. The names look alike across SDKs, so compare each one.

*Running status.* Go joins everything into one constant, set on an `anthropic.ToolResultBlockParam` as `Status: anthropic.ToolResultBlockParamStatusRunning`. C# uses a dot, writing `Status = ToolResultBlockParamStatus.Running` on a `ToolResultBlockParam`. Rust uses two colons, as in `call.result("...").status(ToolResultBlockParamStatus::Running)`.

*Wait tool with a 600-second limit.* The Go type ends in `Param` and sits inside a union field: `{OfWaitTool20261101: &anthropic.WaitTool20261101Param{MaxWaitSeconds: anthropic.Int(600)}}`. C# adds `new WaitTool20261101 { MaxWaitSeconds = 600 }` to a `List<ToolUnion>`. Rust chains `.add_tool(WaitTool20261101::new().max_wait_seconds(600))`.

*Retry count.* A short API overload can end the loop while a slow call is in progress, so check that the port kept 10 retries. That is `anthropic.NewClient(option.WithMaxRetries(10))` in Go, `AnthropicClient client = new() { MaxRetries = 10 };` in C#, and `anthropic::ClientBuilder::from_env().max_retries(10).build()?` in Rust.

*A Rust result ends up with `is_error`.* Look for `error_result()`, which is what sets that field. It is the wrong starting point for a result that reports an async-tool `status`. Begin with `call.result("...")` and attach the state through `.status(...)`.